When an error message in Anthropic's Rust SDK already includes its cause, `source()` skips the part that the message repeats. The cause remains reachable, because `Error::downcast_ref` still finds it, and the item that the repository's `CLAUDE.md` names for the skipping is `error::source_after`. For a separate family of failures, contributors have two shapes to choose from: an opaque `…Error` with `kind()`, or an enum that derives `thiserror::Error`. On conversion into `Error` it uses a variant that fits, and otherwise becomes `Other`.